A site owner who has exported data from Google Search Console can hand those exports to a Claude marketplace plugin and have its skills work from them. Someone who prefers a live approach can instead use the PaidSync connector that ships in the same package. Both options, exports or the live connector, belong to the plugin called Google Search Console by PaidSync.ai.